**Office hours: questions after a latency run on a Claude code-explainer**

A developer brought results from `/claude-api latency-optimize` for a tool built on the Claude API. The target was missed.

**"I picked *No drop*. Why was a smaller model tested at all?"**
*No drop* governs what is kept. Every change that fits is still tested, and the project's eval score decides which ones survive: those scoring at least as well as today, allowing for normal run-to-run noise.

**"The report says the target is out of reach within my limits. Why didn't it loosen one?"**
Only the user relaxes a limit. When a target cannot be met within the chosen cost and quality limits, the workflow states that plainly and shows what relaxing each one would buy.

**"Some of those gains say 'estimate'."**
Gains are measured where the testing budget allowed it. The others are labeled as estimates so that they are not mistaken for measurements.

**"If I do relax cost, what are the steps above *No extra cost*?"**
There are two. *Up to double today's cost* keeps total cost per task within twice the current figure. *No cost limit* treats latency as the priority, whatever each task costs.

**"My p99 improved across 30 tasks. Can I announce that?"**
Treat it as a hint. The p99 describes the slowest 1 in 100 requests and needs many tasks to measure reliably. A few dozen tasks cannot establish it.